# How to sandbox Claude Code's Bash commands in every project on Linux or WSL2

The Claude Code sandbox isolates Bash commands from your filesystem and network. It is off until you enable it, because `sandbox.enabled` defaults to `false`.

1. **Install the dependencies.** Linux and WSL2 need both `bubblewrap` and `socat`.

2. **Choose the right file.** The `/sandbox` panel saves your choice to `.claude/settings.local.json`, so it affects only the project you are in. For all projects, edit `~/.claude/settings.json`. The key is allowed in any settings file, though project and local settings have limits.

   ```json
   {
     "sandbox": {
       "enabled": true
     }
   }
   ```

3. **Decide what a failed start should do.** A sandbox that can't start doesn't stop the session: Claude Code runs commands unsandboxed unless `sandbox.failIfUnavailable` is set too. With that key at `true`, Claude Code exits with an error when the startup check for platform support and dependencies fails, except that in an Anthropic-hosted environment it can start anyway and run commands unsandboxed.

4. **Tune access.** The version below skips most prompts for sandboxed commands and lets `docker compose` run outside the sandbox. It also permits writes to `/tmp/build` and `~/.kube`, hides the PostgreSQL password file, and allows GitHub and npm in advance.

   ```json
   {
     "sandbox": {
       "enabled": true,
       "autoAllowBashIfSandboxed": true,
       "excludedCommands": ["docker compose *"],
       "filesystem": {
         "allowWrite": ["/tmp/build", "~/.kube"],
         "denyRead": ["~/.pgpass"]
       },
       "network": {
         "allowedDomains": ["github.com", "*.npmjs.org"]
       }
     }
   }
   ```

If you later set `enabled` to `false` and still meet filesystem restrictions, check `CLAUDE_CODE_SUBPROCESS_ENV_SCRUB`. While that variable is `1`, some filesystem limits keep applying on Linux and WSL2.